**Q: My guess is that Elation Health went with Claude purely on raw model performance. Did their CEO say as much?**

Performance was only half of her explanation. Kyna Fong, CEO and Co-Founder of Elation Health, said the company chose Claude by Anthropic "for the strength of its model and its reputation for responsible AI." She added: "That balance of performance plus trust was a decisive factor." Elation Health is an electronic health record and billing platform for primary care, and the choice concerned Clinical Insights, its feature for summarizing patient charts. Trust had been one of the challenges with the feature's earlier version, because clinicians needed summaries with citations they could verify against the chart.